**Q: We've got a contract that has been amended several times, and one issue in it needs sign-off from someone above me. Can Claude for Legal help with either problem?**

It has an agent for each, and both belong to the `commercial-legal` plugin in Anthropic's Claude for Legal repository. For the history, use the Amendment Tracer, which traces how a contract has changed across its base agreement and every amendment. For the sign-off, use the Escalation Router, which routes contract issues to the right approver and drafts the ask.

```
/commercial-legal:amendment-history
/commercial-legal:escalation-flagger
```

The first command runs the Amendment Tracer and the second runs the Escalation Router. Note that the router's command says "escalation-flagger" rather than repeating the agent's name. Both agents produce drafts that an attorney reviews before anything is sent or relied on.